What makes Claude write its notes before old lookups vanish? A podcast network's developer asks this while planning to run a transcript fact-checker on Claude Sonnet 5.6. The agent uses the memory tool, which stores notes in files, along with context editing (beta, header `context-management-2025-06-27`), which clears old tool results.

Two prompts to save normally exist when these features are combined. The memory tool itself tells Claude to record its progress while working. Separately, the Claude API warns Claude to save important information when the context approaches the threshold at which clearing starts.

That second prompt is absent on Claude Opus 5.6 and Claude Sonnet 5.6: the API sends those models no such warning. The developer should therefore run full-length episodes past the threshold and check whether the verified claims reached memory in time. A tool whose results Claude loses can be listed in `exclude_tools`, which protects them from clearing.